**What `--hook-timeout` stops**

`--hook-timeout`, 60 seconds by default, bounds the `spawn-runner` hook that the orchestrator runs to start on-demand runners in a Claude Code self-hosted environment (public beta on Team and Enterprise plans). A hook that launches `claude self-hosted-runner` on the orchestrator's host and waits for it, whether in the foreground or with `wait`, is still running when that time ends. The orchestrator then stops the hook along with the processes under it. Those include the runner and the session's Claude process, so any turn still in progress is cut off.